The associated-contacts check in the crm-autopilot skill's cleanup example looks at who attended recent meetings. In the fictional scenario, Maria Chen (`maria.chen@acme.com`) joined an Apr 20 legal review meeting but is not on the deal and not in HubSpot. The skill, part of Anthropic's Small Business plugin, proposes creating the contact and associating it with the deal. That proposal goes through the same approval cycle as the other changes on the review list.